During a workshop, an instructor named Dele sees several attendees stuck on the same red error in a setup cell, before anything has been sent to Claude. They skipped the step of supplying credentials.

The class is running the Claude Cookbook's notebook on memory and context management with Claude Sonnet 4.6, which uses the Anthropic Python SDK. The stop is intentional. When the `API_KEY` variable holds no key, the notebook raises a `ValueError` early, and otherwise it creates the SDK client:

```python
from anthropic import Anthropic

if not API_KEY:
    raise ValueError("ANTHROPIC_API_KEY not found. Copy .env.example to .env and add your API key.")

client = Anthropic(api_key=API_KEY)
```

Dele points out that the message states the fix. Each attendee runs `cp .env.example .env`, adds a key from https://console.anthropic.com/ to `.env`, and runs the setup again, which prints "✓ API key loaded" on success.